When a member of an organization needs a different role, for example moving from `user` to `developer` in a Console or API organization, the change can be made programmatically through the Claude API. The caller sends a POST request naming the member by User ID in the path and giving the new organization role in the body. The endpoint that does this is Update User, at `POST /v1/organizations/users/{user_id}`.